A fix to ported code fails review if it alters any output besides the defect that its marker describes, and it is counted as two changes rather than one. To show that nothing else moved, each fix-now marker gets a separate flagged change that re-runs the parity check, which the kit calls the parity referee. Anthropic's Claude Code Migration Kit lays down this one-marker-per-change rule in `prompts/06-post-parity.md`, its post-parity burndown prompt.